Customers should hear about new features as benefits, along with what arrives soon, known issues and their workarounds, and a way to give feedback, all free of internal jargon. Partner teams such as design, marketing, sales and support need something else: upcoming work that touches them, requests with deadlines, decisions affecting their team and topics open for their input. Both outlines come from stakeholder-update, a skill in Anthropic's Product Management plugin.